**Q: A user opened Claude Desktop after our switch to Claude Enterprise and none of her old chats are there. No error popped up, so I figured it's still working on it?**

The lack of an error proves nothing, because Claude Desktop shows no on-screen error when nothing migrates. Read the app's `main.log`, which usually gives the reason. Causes to check include:

- `importThirdPartyHistoryIntoOrgUUID`, the key that holds your organization ID, didn't arrive as a device policy.
- The user signed in to another organization.
- Claude opened with your cloud provider rather than asking for a Claude Enterprise sign-in. If you removed the cloud provider keys, one of them is still set. If you kept them, the user hasn't clicked **Or sign in with Claude.ai** yet.